# Rare long turns and the attempts that depend on them

An agent attempt on the Claude API is a chain of turns, and an output cap applies to each turn by limiting how many tokens the model can write in it. Few turns come near even a modest cap. Anthropic recorded turn lengths on an internal set of about 130 repository tasks, run with a plain API agent loop, one attempt per task, with the cap at 128,000 tokens:

| Model | Turns over 16,384 tokens | Turns over 64,000 tokens |
| --- | --- | --- |
| Claude Opus 5.5 | 0.56% | none (longest about 61,000) |
| Claude Fable 5.1 | 0.46% | 2 of 14,331 |
| Claude Fable 5.2 | 1.7% (303 of 17,750) | 7 |

Small per-turn shares can still decide many attempts. The same tasks were also run at caps of 16,384 and 64,000 tokens, and in the Opus 5.5 and Fable 5.2 runs a single turn that reached the cap ended its attempt. Such attempts rarely passed. At 16,384 tokens the survivors were 1 of 66 for Opus 5.5, 9 of 117 for Fable 5.1, and 20 of 226 for Fable 5.2.

Claude Opus 5.5 at its default effort, `medium`, shows the effect in its solve rate: 57.6% at 16,384 tokens (the average of two runs) and 75.6% at 64,000. Its 128,000-token run solved 68.9%, which is lower than the 64,000 figure. The cap cannot account for that gap, because it cut off no Opus 5.5 attempt at either setting, and each of those two figures comes from a single run.